# Worked example: four calls to a tool with an optional `region` parameter

A Model Context Protocol (MCP) server on the Streamable HTTP transport exposes a tool named `foo`. Its optional `region` parameter carries `"x-mcp-header": "Region"`, the marker from SEP-2243 (created 2026-02-04, now Final) that tells clients to mirror the argument into the `Mcp-Param-Region` header. Every call below also sends the standard headers `Mcp-Method: tools/call` and `Mcp-Name: foo`.

**Call 1: the arguments contain `"region": "us-west1"`.** The parameter is optional, but it was provided, so the client MUST include its header:

```http
Mcp-Method: tools/call
Mcp-Name: foo
Mcp-Param-Region: us-west1
```

**Call 2: the arguments contain `"region": null`.** The client MUST omit the header:

```http
Mcp-Method: tools/call
Mcp-Name: foo
```

A null differs from an empty string. The value `""` produces a header with an empty value, whereas null produces no header.

**Call 3: `region` does not appear in the arguments.** The client again MUST leave the header out, so the headers are identical to those of call 2.

**Call 4: a faulty client sends `"region": "us-west1"` in the body without `Mcp-Param-Region`.** The headers look like those of calls 2 and 3, but the body now holds a value. The server MUST reject the request with HTTP 400 and the `HeaderMismatch` error code, which is `-32001` in the SEP and `-32020` in the current specification. A proxy or other intermediary on the path MAY reject it with a 400 status code.

The header is therefore absent in three of the calls, and only the body shows whether its absence is required or an error.